# Choosing a gateway credential supplier for self-hosted Claude Managed Agents

When a self-hosted Claude Managed Agents server uses `inference.provider: gateway`, it sends model calls to a model gateway and attaches a credential. `inference.credentials.supplier` is one of four required settings without a default in this mode, alongside `inference.gateway.url`, `inference.gateway.format`, and `inference.gateway.model_map`. With any other provider, these settings don't apply. Pick the supplier by what your gateway accepts.

| Your gateway accepts | Supplier | Also required |
| --- | --- | --- |
| One long-lived key | `env` | `inference.credentials.env.var` |
| Short-lived tokens | `oauth_exchange` | `inference.credentials.assertion.url` and `inference.credentials.assertion.auth.type` |
| Microsoft Entra ID tokens issued to the server's own Azure identity | `azure` | `inference.credentials.azure.scope` |

**Choose `env`** for a static key. Give `env.var` the name of the environment variable that stores the key, not the key.

**Choose `azure`** for Entra ID. Build the scope from the application ID URI, or the application ID, of your gateway's app registration, and add `/.default` at the end.

**Choose `oauth_exchange`** for tokens that expire soon after issue. The server calls an HTTP callback at `assertion.url`, which answers with a signed assertion. A second decision follows. The `inference.credentials.exchange.*` group is optional as a whole: configure it to trade the assertion for a token at an OAuth endpoint, or omit it and the gateway receives whatever the callback returned.

Delivery is configured separately. By default, the credential travels in the `Authorization` header after the word `Bearer`. `inference.credentials.send_as.header` changes the header, and `inference.credentials.send_as.scheme` changes the preceding word. Once the header is anything other than `Authorization`, the default becomes no scheme at all, so set one explicitly if your gateway needs it.